**New to this one. A teammate told me the Docsworth plugin for Claude Code can help with our runbooks and that the changes go through pull requests. Did she get that right?**

She did. Docsworth's listing in the Claude marketplace says the plugin includes "skills to draft, update and verify runbooks through PRs," where PRs are pull requests. That covers three kinds of work on a runbook, a document of operational procedures: drafting one, updating one and verifying one. The listing names pull requests as the route for that work. The runbook skills sit alongside Docsworth's other component, an MCP server that, per the listing, cites only canonical pages inside their review SLA.